`ca.crt` and `tls.crt` are the keys in the `mcp-tunnel` Kubernetes Secret where a Helm install of a Claude Enterprise MCP tunnel keeps its stored certificate authority (CA) and its stored server certificate. This command decodes the CA into a local file:

```bash
kubectl -n mcp-tunnel get secret mcp-tunnel -o jsonpath='{.data.ca\.crt}' | base64 -d > ca.crt
```

It overwrites any `ca.crt` that is already in the current directory. If the install has another install name, use that name in place of `mcp-tunnel`.